**The graph-grounding prompt in the Claude Cookbook knowledge graph guide**

The grounding prompt is the user message that the guide's Python notebook sends to `claude-sonnet-5-5` when graph context is available. It has three parts in a fixed order. An instruction comes first, restricting the answer to the graph and asking for edge citations. The serialized triples, one edge per line, follow inside `<graph>...</graph>` tags. The question comes last, after the label `Question:`.

```python
prompt = f"""Answer using only the knowledge graph below. Cite the specific edges that support your answer.
<graph>
{graph_context}
</graph>
Question: {question}"""
```